In a `write_file` tool for the Claude API, `"eager_input_streaming": true` appears at the same level as `name` and `description`, outside `input_schema`. The tool suits eager input streaming, which sends input fragments without buffering, because `contents` holds the full text of a file. Both `path` and `contents` are required strings.

```json
{
  "name": "write_file",
  "description": "Write text to a file",
  "eager_input_streaming": true,
  "input_schema": {
    "type": "object",
    "properties": {
      "path": {"type": "string"},
      "contents": {"type": "string", "description": "Full file contents"}
    },
    "required": ["path", "contents"]
  }
}
```

The flag is meant for streamed requests from clients that can handle invalid JSON.